**Two ways to hand a JWT-SVID to the Anthropic SDK**

A SPIFFE workload authenticates to the Claude API through Workload Identity Federation by presenting a JWT-SVID, the signed JWT form of its SPIFFE identity, in exchange for an Anthropic access token. The SDK can obtain the JWT-SVID from a file or from a function.

The file route relies on spiffe-helper, a sidecar that fetches the JWT-SVID from SPIRE Agent and keeps a fresh copy on a path such as `/var/run/secrets/anthropic.com/token`. It involves the least code, and every SDK language supports it. The application sets `ANTHROPIC_IDENTITY_TOKEN_FILE` to that path, together with `ANTHROPIC_FEDERATION_RULE_ID`, `ANTHROPIC_ORGANIZATION_ID`, `ANTHROPIC_SERVICE_ACCOUNT_ID` and `ANTHROPIC_WORKSPACE_ID`. A Python client then takes no arguments:

```python
import anthropic

client = anthropic.Anthropic()
```

The token provider route removes spiffe-helper. The application gives the SDK a provider that fetches the JWT-SVID from the SPIFFE Workload API, and this requires a Workload API client library in the application's language. Mature ones exist for Python (py-spiffe) and Go (go-spiffe). In the Python SDK, the provider is the `identity_token_provider` argument of `WorkloadIdentityCredentials`, imported from `anthropic` and passed to the client as `credentials`.

Java is the exception: the Anthropic Java SDK accepts no token provider, so a Java workload uses the file.

Both routes stay current at exchange time. The SDK rereads the file on every token exchange and so picks up the latest rotated SVID. With a provider, it calls the function ahead of each exchange, so the SVID presented is unexpired.